Staying under the token limit doesn't guarantee that a request fits on Claude Models on Google Cloud (Google managed). Picture a call to Claude Opus 4.6, which has a 1M-token context window there, with many images attached. The size of the request might become the binding constraint before the tokens do, and large documents can have the same effect. The constraint in question is Agent Platform's request payload limit of 30 MB.